**Watching secret expiry and queue time on self-hosted runners**

Hana looks after the machines that run Claude Code sessions on her company's own hardware. She tracks the credential's expiry date with a calendar reminder, and she hears about slow starts only when developers complain in chat.

The Claude Code self-hosted runner reports both things itself as of version 2.1.346, released December 11, 2026. That release added a daily log warning that begins 30 days before the environment secret expires, along with a metric holding the secret's expiry time. Hana can alert on the metric and drop the reminder.

For slow starts, the release added this metric to each runner's `/metrics`:

```
claude_code_self_hosted_runner_session_queue_wait_seconds
```

It shows how long sessions waited for a runner. By collecting `/metrics` from every runner, Hana can see the waits directly and judge whether she has enough runners.